Rosa runs operations at a marketing agency and keeps a spreadsheet of the Claude workflows that staff have built, updating it by asking around in chat. It is always out of date.

The "Inventory" tab in **Organization settings > Plugins & skills** gives her a better list on Claude Team and Enterprise plans. It covers skills, which are packaged workflows that Claude can use, and plugins, which can bundle skills. For the skills and plugins that users created or shared, the tab shows metadata, sharing status, and scan status. Scan status relates to the Enterprise plan's check for malicious content. The tab does not show the contents of these user-created or shared items. Rosa can see that a designer's skill exists and whether it has been shared, but the Inventory tab won't let her read what is inside it.